Two legal documents govern the use of Sana in Claude for Workday answers and actions. An organization checking the terms should look at its own Workday Universal Main Subscription Agreement (UMSA) and at Workday's End-User License Agreement, found at https://www.workday.com/en-us/legal/end-user-agreement.html. Both are named as conditions of use in the Claude marketplace listing for the plugin Sana from Workday.